Signed commits are the recommended way to ensure the provenance of an organization's Agent Skills, where provenance means the origin of a Skill's content. They are used in the Git repository that stores the Skill directories, each containing `SKILL.md` and any bundled files. Signed commits belong to integrity verification in an enterprise versioning strategy, alongside checksums that are computed for reviewed Skills and verified at deployment time.